A game studio keeps a written baseline for its Claude settings. Each quarter, a tools engineer asks an administrator for screenshots and compares them with that document by hand. He wants a script to do the comparison, but he has no administrator login.

He doesn't need one. The Compliance API's effective organization settings endpoint, `GET /v1/compliance/organizations/{org_uuid}/settings`, returns the enforced settings of one organization linked under the parent, and it works without administrator Console access. It is meant for attesting that these controls match a documented baseline:

* retention windows
* content redaction
* single sign-on enforcement
* the IP allowlist
* session-duration controls

His script authenticates with a Compliance Access Key that carries `read:compliance_org_data`, fetches the settings of each linked organization, and flags any returned value that departs from the studio's baseline.